Picture a nightly job that fires thousands of Claude API calls at once and sees many rejected because demand is high or service capacity has been reached. Exponential backoff is the baseline fix. The job could also place its requests in a queue, distribute them across a longer period, or use another model such as Haiku, which is often less loaded. These are the mitigations for the 529 Overloaded error, typed `overloaded_error`.